For a Claude Platform workspace, **Safety Case and Transcript storage** accepts the bucket that already sits under **Sealed Safety Data storage**. Both are settings of Enterprise Frontier Safeguards (EFS, in beta), and you can make this selection at the first save or come back to it later. The condition depends on the bucket type. With Amazon S3, the bucket must be one that can receive Transcripts (readable prompt and response copies) and Safety Cases. With Google Cloud Storage, the Data retention page must show the setting.